An `insert` call adds `insert_text` after the line numbered `insert_line` in a file held by the Claude API memory tool, the client-side tool for files under `/memories`. In the example, the text lands after line 2. Allowed values run from `0`, meaning the beginning of the file, up to the file's line count. When your application finishes the edit, the recommended reply is `"The file {path} has been edited."`

```json
{
  "command": "insert",
  "path": "/memories/todo.txt",
  "insert_line": 2,
  "insert_text": "- Review memory tool documentation\n"
}
```